# qpdf and pdftk compared: merging, splitting and rotating

The pdf skill in Anthropic's anthropics/skills repository shows two command-line programs, qpdf and pdftk, performing the same three operations on PDF files. The skill lists pdftk for use only if it is available, and its Quick Reference table picks qpdf as the best tool for merging on the command line.

**Merging.** With qpdf, the command starts from `--empty`, lists the inputs after `--pages`, and puts the output name after a double dash. With pdftk, the inputs come first, followed by `cat output` and the new file's name.

```bash
qpdf --empty --pages file1.pdf file2.pdf -- merged.pdf
pdftk file1.pdf file2.pdf cat output merged.pdf
```

**Splitting.** Here the two examples differ most. Each qpdf command names a page range and a destination file, so pages 1-5 and pages 6-10 take one command apiece. The pdftk version is the single keyword `burst`, with neither a range nor an output name.

```bash
qpdf input.pdf --pages . 1-5 -- pages1-5.pdf
qpdf input.pdf --pages . 6-10 -- pages6-10.pdf
pdftk input.pdf burst
```

**Rotating.** For qpdf, the angle and the page number share one option: `--rotate=+90:1` turns page 1 by 90 degrees. The pdftk example uses the keyword `rotate` with the argument `1east` and then names the result after `output`.

```bash
qpdf input.pdf output.pdf --rotate=+90:1
pdftk input.pdf rotate 1east output rotated.pdf
```